403 `permission_error` is a non-retryable Claude API error meaning that the request is not allowed for this credential. Its fix lies in the Console: review the organization's access and the workspace settings there. A credential belongs to an organization or workspace, and one cause of the 403 is that this organization or workspace may not perform the operation. Where an access requirement blocked the call, the error message says what to do.